# Comparing the Key-Related Error Codes in the Claude API Beta

Two beta error codes in the Claude API concern customer-managed encryption keys (CMEK). They share an HTTP status, and their descriptions differ only in how certain the organization's use of such keys is.

| | `cmek_not_ruled_out` | `cmek_operation_unsupported` |
|---|---|---|
| HTTP status | 400 | 400 |
| The request is not supported for an organization that... | may use customer-managed encryption keys | uses customer-managed encryption keys |
| `details` type | `BetaCMEKNotRuledOutErrorDetails` | `BetaCMEKOperationUnsupportedErrorDetails` |

The first code covers the case where CMEK use is a possibility, and the second covers the case where it is a fact. Because both arrive with status 400, the status cannot separate them, and the `error_code` string can. Every error details object in the Beta reference has an `error_code` field pinned to one string, so each `details` type has one possible code:

```json
{ "error_code": "cmek_not_ruled_out" }
```

```json
{ "error_code": "cmek_operation_unsupported" }
```

Four neighbouring codes, in two pairs, have error details objects of their own.

- External keys: `external_key_not_found` uses `BetaExternalKeyNotFoundErrorDetails`, and `external_key_provider_mismatch` uses `BetaExternalKeyProviderMismatchErrorDetails`.
- GCP (Google Cloud) projects: `gcp_project_controlled_by_another_organization` uses `BetaGCPProjectControlledByAnotherOrganizationErrorDetails`, and `gcp_project_not_verified` uses `BetaGCPProjectNotVerifiedErrorDetails`.

All six of these details objects have the same shape, a single `error_code` field fixed to the matching string.